**Business, government, and .edu email addresses with Claude Console login**

Business, government, and .edu email users who request a Claude Console login email and don't receive it may need to contact their IT department to adjust email security settings. This applies alongside the general checks for any user: looking in spam and junk folders and in quarantined emails, whitelisting @mail.anthropic.com, and trying the login again after a few minutes.